The Prior Authorization Review Skill (`prior-auth-review-skill`, in the anthropics/healthcare GitHub repository) is a Claude Code skill that helps health insurance payers review prior authorization requests. Its instructions name five mistakes for Claude to avoid. Claude must not generate fake data when a query to one of the skill's MCP connectors fails, skip prerequisite checks, overwrite existing files without checking, proceed when the current subskill (one of the skill's two workflow stages) had errors, or call the ICD-10 MCP, the diagnosis code lookup connector, multiple times for the same codes.